**`disabledBuiltinTools` in Code sessions**

`disabledBuiltinTools` is a Claude Desktop on 3P (third-party) configuration key that removes the tools it lists from Code sessions, which run the embedded Claude Code engine. A web tool that an administrator removes only outside Code is the exception and stays available there. A `Read(…)` rule in the list applies to Claude's file tools, but only in part to shell commands. On top of the list, tools that the provider doesn't support are dropped automatically, for example WebSearch on Amazon Bedrock.